**Whatagraph Marketing: A Claude Plugin for Whatagraph Data**

Whatagraph Marketing is a plugin listed in the Claude marketplace. Its listing describes it as a set of marketing playbooks that work on the user's own Whatagraph data, for Google Ads, Meta, GA4, LinkedIn, TikTok and more. The listing names eight kinds of work: daily checks, pacing, weekly reports, tracking checks, a sweep across every client, live shareable reports, scheduled checks and approved campaign edits.

The first entry under "What's included" is a connector named Whatagraph, which connects to `mcp.whatagraph.com`. Among the other entries, the listing names these seven:

- `account-changes`
- `add-missing-data`
- `budget-pacing`
- `client-setup`
- `creative-review`
- `daily-check`
- `portfolio-check`

Each of these has its own description, and `creative-review` is a useful one to read closely because it deals with the ads themselves. "Creatives" are the ads' visual material, and according to the listing `creative-review` looks at the actual images next to their results. It does this for Meta, Google, TikTok, LinkedIn and other channels. The review covers which creatives are winners, which are losers, what the best ones share, and fatigue. A marketer who wants to know what a client's strongest images have in common is asking the kind of question that `creative-review` is described as answering, since the picture and the performance figures are considered together.